One endpoint defines the scope of data handling eligibility when Claude controls a desktop: `/v1/messages`, with the `computer` toolset or tool declared in the request. Requests of that kind are eligible for HIPAA readiness on Claude Platform. They are also eligible for zero data retention, subject to restrictions on Covered Models. The `computer` toolset and the earlier tool versions are forms of the same feature, the computer use tool.